**Putting the right app name beside each row**

A sports league's IT team is building a review screen and wants each Claude conversation labeled with the app it came from. The first draft guesses from the wording of the prompts.

Local session objects in the Compliance API, which describe Claude Enterprise sessions on users' machines, state this in `product_surface`. A Python lookup covers four of the values:

```python
LABELS = {
    "cowork": "Cowork in Claude Desktop",
    "claude_code": "Claude Code",
    "claude_science": "Claude Science",
    "claude_in_chrome": "Claude in Chrome built-in chat",
}

def label(session):
    surface = session["product_surface"]
    if surface is None:
        return "Product not recorded"
    return LABELS.get(surface, surface)
```

`cowork` here means Cowork running on the user's machine, and `null` means that the product was not recorded. Values starting with `office_agents` belong to the Microsoft 365 and Google add-ins. Unlisted values pass through unchanged.